# Code review: summarizing environment updates in Python

This function summarizes entries from the `updates` array of an `environment_updated` activity, returned by the Claude Compliance API at `GET /v1/compliance/activities`.

```python
def summarize(u):
    if u["type"] == "network":
        mcp = "on" if u.get("current_allow_mcp_servers") else "off"
        added = u.get("num_added_hosts") or 0
        return f"MCP egress {mcp}, {added} hosts added"
    if u["type"] == "packages":
        return f"{u['num_added_packages']} new packages"
    if u["type"] == "products":
        if not u.get("current_products"):
            return "no product may start sessions"
        return "products changed"
```

**MCP flag.** `current_allow_mcp_servers` is unset when the new networking mode has no such setting, so printing "off" misreports that case. Handle true, false and unset separately. The same applies to `previous_allow_mcp_servers`, `previous_allow_package_managers` and `current_allow_package_managers`.

**Host count.** `or 0` hides a distinction. `num_added_hosts` and `num_removed_hosts` are unset when either side of the change carried no allowlist. Likewise `previous_num_allowed_hosts` and `current_num_allowed_hosts` are unset when their side's mode has no allowlist.

**Packages.** "New packages" overstates things, since a version change counts as one removed and one added. Print `num_removed_packages` too, along with `previous_num_packages` and `current_num_packages`. All four count distinct specs across every package manager, and the specs are never recorded.

**Products.** The empty case is inverted. `current_products` names the products that may start new sessions in the environment, such as `claude_tag`, and it is empty when every product may. The wording "changed" is also too firm: the entry means the list was set, or may have been set where a failed change has an unknown outcome. No before-and-after comparison is possible from the entry, because the earlier list is not recorded.